A build engineer gets a message from his manager, an Owner on claude.ai: the environment for running Claude Code sessions on company hardware already exists, and here is its secret. He holds no Owner role and wonders whether to launch the interactive walkthrough.

He should use the manual steps. A Claude Code self-hosted environment (public beta on Team and Enterprise plans) can be set up in two ways. The guided setup, `claude self-hosted-runner setup`, starts an interactive Claude Code session and needs an Owner sign-in. That makes the manual steps the route when an Owner created the environment and handed over the secret. They are also the route on any host where an interactive session isn't possible.

Since the environment exists, he skips creating it and begins by starting the runner, the process that executes sessions, from a terminal on the host.